A tool call arrives as the very first thing in a turn, with no sentence announcing the plan. Many more calls follow, and hardly any text meant for the user appears among them. Both are known behaviors of Claude Fable 5.2: it might begin using tools without an introduction, and it can carry on through long sequences of tool calls with little commentary. Products that display the model's text as progress should be checked for this during long turns.